Against the older model a Claude app was migrating away from, the winning configuration of one frontier-hard cost search looked 48% cheaper in its best single run and 43% cheaper once fresh repeats were averaged. The larger figure overstated the saving by several points because it sat at the favorable end of a spread. It came from the single cheapest selection pass, a run made while the winner was being picked. These values describe one benchmark eval, so a team should re-measure on its own eval.